To get a rough idea of which projects drive overage, a Claude Enterprise organization can read a figure that spreads each member's daily metered overage spend (after discounts, before credits) over their projects, weighted by the list price of requests their sessions made in each. Usage outside projects is not represented, and the figure should not be treated as a bill. It arrives as a decimal string in minor units, so "500" in USD is $5, is summed over the window in rollup mode, and is null if spend reporting is off or data is temporarily unavailable. The beta Get Project Usage endpoint (`GET /v1/organizations/analytics/projects`, `read:analytics`) calls it `estimated_overage_spend`.